An email from the network team lands in a developer's inbox at a craft-supplies marketplace. Attached is a bundle with the decrypting proxy's root certificate and a few other certificates. He is tempted to drop the whole bundle into the project repository and build from there.

For an MCP tunnel in Claude Enterprise behind a TLS-intercepting forward proxy, the input has to be cleaner. Create an empty directory. In it, save the forward proxy's certificate authority (CA) certificate in PEM format under the name `forward-proxy-ca.crt`. The file must contain no private key and no other CA, so take only the forward proxy's root CA certificate from the bundle.

The Dockerfile goes in that same directory and copies the file by name into whichever image you rebuild, `tunnel-gateway` or `tunnel-client`:

```dockerfile
COPY --chmod=644 forward-proxy-ca.crt /etc/ssl/certs/forward-proxy-ca.crt
```